Forty prompts written for Claude Haiku 4.5 power a used-car marketplace's listing cleanup, which pulls make, mileage and trim out of sellers' free text. After pointing them at `claude-haiku-5-5`, the developer starts rewording them by trial and error, using generic tips collected from forums.

Anthropic publishes something more targeted: a guide titled "Prompting Claude Haiku 5.5". It exists because Claude Haiku 5.5 has behavioral differences and prompting patterns specific to it, which general advice would not describe. Reading it first gives the developer a basis for deciding which of the forty prompts to revise. It is at https://platform.claude.com/docs/en/build-with-claude/prompt-engineering/prompting-claude-haiku-5-5.

The guide is about prompt wording and model behavior. Code changes for the upgrade are covered separately, in the Claude Haiku 5.5 migration guide, so a team moving from an earlier model has a use for both.